The setup component of the Claude Enterprise MCP tunnel stack can handle certificates when it has a setup token from an Owner. It creates a certificate authority (CA) and the server certificate required by the proxy (`mcp-proxy`), and it adds the CA to the tunnel through the tunnel certificate API, which is in beta. Two costs come with this route. The CA key is in the deployment, and whoever holds the setup token is able to add a CA to the tunnel or revoke one.